**Glossary: credentials and their scope in self-hosted Claude Managed Agents**

These entries describe Claude Managed Agents, which is in beta under the header `managed-agents-2026-04-01`.

**Worker.** The process you operate in a self-hosted environment. It claims work items and submits results back to sessions.

**Environment service key (`ANTHROPIC_ENVIRONMENT_KEY`).** The credential that authorizes polling one environment's work queue and submitting results. It belongs in a secrets manager.

**Revocation.** The response to a suspected leak of the service key: revoke it, then generate a replacement without delay. Because revocation is validated with each request, the worker's next call is already affected.

**Cloud platform credentials.** What the worker authenticates with when you use Managed Agents through a cloud platform, such as Claude Platform on AWS or Claude Models on Google Cloud (Anthropic managed). In that setup they replace the environment service key.

**Worker's IAM role (Google Cloud).** On Claude Models on Google Cloud (Anthropic managed), this role is effective in every workspace of the Google Cloud project.

**Google Cloud project.** The boundary that keeps untrusted workloads apart on Claude Models on Google Cloud (Anthropic managed). Because the IAM role is project-wide, use one project per untrusted workload instead of relying on workspaces.

**Custom tool credentials.** Secrets that a tool of your own uses. If they sit on the worker's host, other code on that host may reach them directly.

**Permission policy.** A setting that decides whether the model's call to a tool runs. It does not guard a custom tool's code or credentials from code on the worker's host, so serve a tool that needs `always_ask` or `auto` from a process beyond the sandbox's reach.